A film festival's ticketing kiosk will answer visitor questions with Claude for ten days. The developer plans a calendar reminder to shut off its credential by hand after closing night.

A Developer API key can end by itself. You choose its expiration when you create it on the API keys page of the Claude Console (`platform.claude.com/keys/api-keys`). The options are a preset of 3 hours, 1 day, 7 days, or 30 days; a custom date and time; or **Never**, meant for keys you keep in a secrets manager and rotate yourself.

No preset matches ten days, so a custom date and time fits the kiosk. The developer should check it carefully, since the expiration can't be changed afterward.

If the organization has a maximum expiration policy, the Console limits presets and custom dates to that maximum and doesn't offer **Never**.